The value `managed-agents-2026-04-01` identifies the beta header that requests need in order to use prebuilt self-hosted workers in Claude Managed Agents. A self-hosted worker is a process that you deploy to claim sessions from a queue and run their tool calls. The prebuilt workers are in beta on the Claude API and on Claude Platform on AWS, and this header is the only one listed as required for them.

```
managed-agents-2026-04-01
```